Square brackets appear in several parameter names of Claude Platform's beta Usage and Cost Analytics API, among them `group_by[]` and `models[]`, and curl needs a flag to handle them. Being a beta, the API also expects an opt-in header each time it is called over raw HTTP. The SDKs and the `ant` CLI send that header on their own; curl does not. Add `--globoff` and `anthropic-beta: analytics-usage-cost-2026-08-24`, as in this Console example that uses an `org:admin` OAuth token:

```bash
curl --globoff \
  -H "authorization: Bearer $ANTHROPIC_AUTH_TOKEN" \
  -H "anthropic-beta: analytics-usage-cost-2026-08-24" \
  "https://api.anthropic.com/v1/organizations/analytics/usage?starting_at=$START&group_by[]=model"
```